**When vector-only search misranks an incident query**

For the question "what happened with INC-2023-Q4-011?", semantic search with vector embeddings alone ranked the cybersecurity incident first but followed it with financial analysis, passing over the more relevant software engineering material. Merging in BM25 lexical search changed the order to cybersecurity, then software engineering, then legal developments. The Building with the Claude API course on Claude Academy uses this comparison to show how the two methods together can get past the limits of each, and the improved order comes from its hybrid `Retriever` class.